While debugging a desktop automation run, a site reliability engineer finds a keystroke in the log and wants to know where the request came from. Did the model ask for it itself, or did something else ask in the model's place?

The answer sits in the `caller` field. In the Claude Messages API, tool use blocks from the computer toolset, including `ComputerKeyToolUseBlock` and `ComputerDoubleClickToolUseBlock`, carry a `caller` of type `ToolUseCaller`. It states which party invoked the tool call: the model directly, or a server tool on its behalf.

A tool use block is the object with `type: "tool_use"` that represents one call. The engineer should record `caller` next to the block's `id` and `name`, since `name` identifies only the action and `toolset_name` is `"computer"` for all of these blocks.